Opening an existing MCP tunnel's page in claude.ai settles which instructions to read first for the Claude Enterprise tunnel stack. Look for the **Connect tokens** section, and check for **Beta token** or a **Beta** badge. If **Connect tokens** is absent, or either Beta marker is present, the tunnel is a research preview tunnel, and the procedure for upgrading from research preview comes first.